A data scientist has asked Claude Code to compare models on tau2-bench over several repeated runs, and he wants to know what files he will end up with and how the repeats get combined.

Anthropic's eval-audit-and-sweep skill, from the "Picking the Right Model" workshop, tells Claude to separate collection from plotting. For each trial, which is simply an independent rerun, Claude writes one `sweep_results_<trial>.json`. A separate script, `plot.py`, then globs those files and averages them. It emits four outputs: `sweep_tokens.png`, `sweep_cost.png`, `sweep_latency.png` and `sweep_report.html`. The plots follow the encoding laid out in section 3 of `sweep.md`, the skill's general guide to grid, instrumentation and plotting. The plotter needs `pip install matplotlib`, which is not among tau2's dependencies.